**What produces `messages[i] (user) content[j] (text) removed` in `prefix_diff.py`? No user deleted anything.**

Your harness probably did. That line, and its sibling ending in `inserted`, marks the inject-then-strip reminder bug: a per-turn text block went into a user turn and was taken out on the next request, or it was added to the turn after the fact.

Claude API preserved thinking verifies that the conversation ahead of a replayed thinking block is unchanged, so either move is an edit. The diagnosis patterns are `reminder_stripped`, `history_block_stripped` and `block_inserted`, with kind `blocks_removed` or `blocks_inserted`.

Look first for a regex that strips reminder tags from past turns, then for helper functions that inject and later strip. Reminders that were already sent have to stay in place.